**Telling whether a tunnel token was rotated**

Each connector token value revealed through the Claude API comes with an identifier that holds steady while that value is current and becomes different once the token is rotated. Comparing the identifier across two calls to `POST /v1/tunnels/{tunnel_id}/reveal_token` therefore shows whether a rotation took place. The identifier is the `id` string of the returned `BetaTunnelToken` object. It belongs to the Tunnels API, a research preview that needs `anthropic-beta: mcp-tunnels-2026-06-22` and can change with no deprecation period.